Each hop of the exchange that takes an Azure Kubernetes Service (AKS) pod to the Claude API through Entra Workload Identity has its own audience, and the two should never be swapped. At Anthropic, the `aud` of the Entra-issued v2.0 token is the client ID (`<APP_ID>`) of the app registration representing the Claude API audience. At Microsoft Entra, one hop earlier, the incoming Kubernetes service account token falls under a fixed audience that you set on the federated credential: `api://AzureADTokenExchange`.